**Q: After updating Claude Code I noticed two things: a new choice when it asks to run a Bash command, and messages from my other sessions cut to one line. Are both intentional?**

Both came in Claude Code 2.1.247. Bash permission prompts gained a tip pointing to auto mode, together with a one-keystroke option labeled "Yes, and switch to auto mode".

The shortened messages are cross-session peer messages, meaning messages sent from another session. That release changed them to collapse by default to a one-line preview in this form:

```
Message from @<sender>: <first line>
```

Nothing is lost. Press Ctrl+O to expand the preview and read the full body.